A live agent battle was billed as the final test of a sequence of skills: shipping a first managed agent, giving that agent memory, writing evals (evaluations) that move the score, and composing multi-agent systems. Anthropic said the hands-on sessions covering these topics were the ones it uses for training its own technical staff, in a form adapted for attendees. They made up the Workshops track at Code with Claude: Extended Tokyo, scheduled for 11 June 2026.